# Troubleshooting: the Python Agent SDK applies settings you never passed

**Symptom.** A `query()` call from `claude-agent-sdk` follows rules or values that appear nowhere in your Python code.

**Cause 1: `setting_sources` is unset.** Omitting this `ClaudeAgentOptions` option makes `query()` load user, project and local settings, just as the Claude Code CLI would. (The default is different if you set the `skills` option.) Inspect the three files: `~/.claude/settings.json` for global user settings, `.claude/settings.json` for the shared, version-controlled project settings, and `.claude/settings.local.json` for local project settings. The last one is easy to miss in a repository because it is gitignored when Claude Code saves a setting to it. To stop all three from loading, pass an empty list:

```python
from claude_agent_sdk import ClaudeAgentOptions

options = ClaudeAgentOptions(setting_sources=[])
```

**Cause 2: the SDK is too old for `[]`.** Python SDK 0.1.59 and earlier handled an empty list as if the option had been omitted, so filesystem settings stayed on. Upgrade to a newer release. The TypeScript SDK does not have this problem.

**Cause 3: you expected code to replace a file's permission rules.** Rules supplied through `allowed_tools` or `settings` are added to whatever the loaded files define, so the files' rules remain in force. Single values behave differently: for most of them, Claude Code takes the one in `settings` over the one in the files.

**Cause 4: the input is outside the reach of `setting_sources`.** Managed policy and some other inputs load independently of this option, even when the list is empty. Managed policy settings also outrank most programmatic options, so changing your Python arguments may not override them.